Two paragraphs at most, no legal terms of art, and a procurement or department-head reader: these defaults apply to a business contract summary when the team's house style doesn't name the readers or the length. A team's own preferences live under `## House style` in `~/.claude/plugins/config/claude-for-legal/commercial-legal/CLAUDE.md`. If the intended reader isn't clear from context, Claude should ask. The stakeholder-summary skill of the commercial-legal plugin, in Anthropic's claude-for-legal GitHub repository, sets out this approach.